**The `w` key in a `claude remote-control` terminal**

Pressing `w` in the terminal where Claude Code's `claude remote-control` server is running switches its spawn mode. A server in `same-dir` mode moves to `worktree`, and one in `worktree` mode moves to `same-dir`. The key applies while the server runs in one of those two modes, and the switch requires either a git repository or a `WorktreeCreate` hook. Claude Code keeps the mode you switch to as the project's saved spawn mode.